**Field glossary: who and what account a Claude Code Analytics API record describes**

Every record from the Claude Code Analytics API carries dimensions, the descriptive fields that say what its metrics apply to. This glossary covers the four account and identity dimensions and the date. The API belongs to the Admin API, which isn't available to organizations on the claude.ai Team plan.

**`actor`.** The user or API key that performed the Claude Code actions. Its shape depends on `type`. A `user_actor` carries `email_address` and represents someone who authenticated through OAuth, the most common case. An `api_actor` carries `api_key_name` and represents authentication with an API key. Code should branch on `type` before reading the identifier:

```python
def actor_id(record):
    actor = record["actor"]
    if actor["type"] == "user_actor":
        return actor["email_address"]
    return actor["api_key_name"]
```

**`organization_id`.** The UUID of the organization, such as `dc9f6c26-b22c-4831-8d01-0446bada88f1`.

**`customer_type`.** The type of customer account, either `api` or `subscription`. Whichever value appears, the record describes only usage authenticated against your Claude Console organization. When someone signs in to Claude Code with a Claude subscription plan such as Pro, Max, Team or Enterprise, the usage is attributed to their claude.ai organization and this API doesn't return it. For Claude Enterprise organizations, the Claude Enterprise Analytics API reports that activity, using an Analytics API key instead of an Admin API key.

**`subscription_type`.** The subscription type reported with the usage: `enterprise`, `team`, or `null` when there is none. Parsers must accept the `null`.

**`date`.** A full RFC 3339 timestamp in UTC, for example `2025-09-08T00:00:00Z`, rather than a bare YYYY-MM-DD string.